# Decision guide: which field answers which question after a Claude Fable 5 fallback

Server-side fallback is a beta Messages API feature (header `server-side-fallback-2026-06-01`, on the Claude API and Claude Platform on AWS) that retries a turn on Claude Opus 4.8 when Claude Fable 5's safety classifiers block it. The response offers several signals, and each suits a different question.

**Did a fallback model serve this turn?** Search `response.usage.iterations`, the per-attempt usage list, for an entry whose `type` is `"fallback_message"`. This is the reliable test. It also catches sticky-served turns, which are routed directly to the fallback model after an earlier turn in the conversation fell back and which contain no `{"type": "fallback"}` block.

**What if the turn was streamed?** Run the same test on the message from `stream.get_final_message()` in the Anthropic Python SDK. Events seen during the stream cannot settle the question alone, since a stream served directly by the fallback model produces no fallback event.

**Where in the text did the model change?** Find the `{"type": "fallback"}` content block. After a mid-stream block by Claude Fable 5's classifier, the final message holds the partial output, then that block, then the continuation from Claude Opus 4.8. The retry happens on the same stream, and none of the streamed output is thrown away.

**How many tokens did the turn use?** Read the top-level `usage` fields. `usage.input_tokens` is counted a single time for the turn, and `usage.output_tokens` reflects the answer.

**How many tokens belong to each model?** Go back to `usage.iterations`, which gives exact per-model attribution.

| Need | Read |
|---|---|
| Fallback served the turn | `"fallback_message"` in `usage.iterations` |
| Position of the switch | `fallback` content block |
| Turn-level tokens | `usage.input_tokens`, `usage.output_tokens` |
| Per-model tokens | `usage.iterations` |